**Q: I have a hunch our Claude API conversation code is quietly mutating history. Before I add logging everywhere, what should be checked?**

Read the loop itself and answer two questions. First, is a cache breakpoint set, meaning the marker prompt caching relies on? Second, between one call and the next, does any code edit, shorten or rearrange the earlier messages, the `system` prompt or the `tools` list?

`/claude-api latency-optimize` starts with the same reading whenever a developer suspects altered turns or reports that caching isn't working. If something does change those parts, it tells you where. Your hunch may also turn out wrong: if earlier messages, `system` and `tools` all pass through unchanged, the workflow says exactly that, and it counts as a real finding.